Priyanka has sent a handful of requests to the Claude API for her warehouse's restocking script. Each one returns a single answer, and she is stuck on how to make Claude check stock, look at the result and choose the next step by itself.

What she needs is the agent loop, the cycle in which Claude acts, observes and decides. On the Claude Platform she has two ways to get one in her own code. She can write the loop by hand, or she can collapse that hand-written loop with the Tool Runner in the Claude SDK.

The Claude Academy course Claude Platform 101 takes them in that order. Learners build the loop by hand first to see how Claude acts, observes and decides, and they adopt the Tool Runner once they understand what it does for them.